The Claude for Microsoft 365 add-in, used in Excel, PowerPoint, Word, and Outlook, can have its settings managed by admins in the Enterprise Admin Console, in a beta announced November 20, 2026. Those settings apply only to members who sign in to that organization. Members can still change the add-in's connection or log in with another paid account. If a member logs in with a personal plan, for example, prompts and document content go to Anthropic.